Before letting his team install a third-party plugin, Andre reads its code to learn which slash commands, tools and agents it adds, and whether it can intercept the Enter key. He has been doing this with text searches.

Claude Code's validator covers both questions:

```
claude plugin validate
```

Version 2.1.333 (November 30, 2026) improved it to list the names that a mod, the plugin's hook code, spells at its `$.command.register`, `$.tool.register` and `$.agent.register` calls. It also began listing mods whose `ui.key` hook may take Enter in the prompt box. The `ui.key` event lets a hook pass on or take a key pressed in the terminal. The list covers names spelled at those calls, so Andre also runs the command with `--json`, which marks calls that may register other names.